**Q: Experienced backend dev here. I want one thorough Claude course covering retrieval, agents, tool calling, the lot. Does that exist, and how long is it?**

Take Building with the Claude API on Claude Academy. It covers the full spectrum of working with Anthropic models using the Claude API: prompting, tool use, RAG (retrieval-augmented generation), agents, MCP (Model Context Protocol), and production patterns. Plan for roughly 9 hours, spread across 67 lessons and 8 quizzes. That makes it the longest of the three courses that Claude Academy's Claude Platform page lists under "Start here".